**Which scope changes Outlook mail, settings, or calendars**

Setting up automatic replies, creating or deleting mail filters, and managing categories through the local Microsoft 365 connector in Claude Desktop all fall under `MailboxSettings.ReadWrite`. Creating, updating, deleting, or answering a calendar event calls for `Calendars.ReadWrite`. Work on drafts and messages is separate: creating, updating, and deleting drafts, trashing, untrashing, and deleting messages, adding or removing a message's categories, and (from Claude Desktop 19.39161.0) marking messages read or unread belong to `Mail.ReadWrite`.